Minimal setup work is what Anthropic says a Claude user can expect when starting with its proactive agent app. Three things come across from the person's existing Claude account: their memory, their skills and their connected apps. Anthropic calls this context from Claude the foundation of the app, which is named Claude Duet. What changes for the user is how the two work together.